Over the phone, Priya is coaching her father, a retired carpenter, through buying a paid Claude plan on his Android handset. "Tap the little cog at the bottom of the menu," she says. He answers that there is no cog, only two letters.

Those letters are what he needs. In Claude for Android, the way into Settings sits at the bottom of the side menu, and it can take one of three forms: a gear, the user's initials, or the user's photo. Priya's father is seeing his initials, so tapping them takes him to Settings just as tapping a gear would.

Settings is where signing up for the Claude Pro plan continues. There he taps "Upgrade" on the "Want more Claude?" card and then "Pro," or, if he sees a "Claude Pro" card instead, he taps the button on it that starts with "Get Pro plan."